Can a conversation live with an outdated tool description? If so, resend the bytes it first received, unchanged, until the conversation ends. If the new text or schema has to reach the model, publish it as a differently named tool. These are the choices on Claude Mythos 5.2 and other preserved-thinking models, where the Claude API invalidates `thinking` blocks once a same-name definition is rebuilt. They apply whenever the harness is not using the `inline-tools-2026-09-15` beta, the one setting in which a same-name change has an append-only form.